**Q: After I added `graph_client_id` to our Claude for M365 manifest, per-user AWS regions stopped applying. I thought that key only affected Bedrock sign-in?**

It reaches further. On a manifest with `graph_client_id`, which points the add-in at your own Entra app registration, every Microsoft Entra sign-in moves to your application. Two things change as a result.

First, extension attributes (per-user values stored in the Entra directory) that were written for Anthropic's application no longer reach the add-in. Configure them again on your application.

Second, if you run a bootstrap endpoint, a service of yours that returns per-user configuration, the token it receives has a different audience. The audience becomes your application ID, or the API that `entra_scope` names if you set that key. The endpoint validates the audience, so it should expect the new value.